**What a system message can contain in Go v2 (Claude API)**

System message content is narrower than general content in v2 of Anthropic's Go SDK, which sends API version `2026-10-21`. The standard `SystemMessageParam.Content` takes text blocks, typed `[]TextBlockParam`. The beta version accepts `text`, `tool_addition`, and `tool_removal` blocks. To pass text to `NewBetaSystemMessage`, replace `anthropic.NewBetaTextBlock("Be brief.")` with:

```go
anthropic.BetaSystemMessageParamContentUnion{OfText: &anthropic.BetaTextBlockParam{Text: "Be brief."}}
```

That matches the type of `BetaSystemMessageParam.Content`, which is `[]BetaSystemMessageParamContentUnion`.